**Why an evaluation hasn't happened yet in Claude Managed Agents**

Open scripts delay evaluation. If a Claude Managed Agents session was created with async tools and the agent still has a script open, a developer watching for the outcome to be assessed will keep waiting. The wait ends when the last open script is gone, or earlier if a stop ends the turn. This timing rule applies to the session's outcome evaluation.